A public library's web developer generates short book blurbs with `claude-opus-5-6` through the Python SDK. She inherited an API key from a colleague and searches the reply text in vain for a hint of which project area it belongs to.

That information travels in an HTTP response header of the Claude API, `anthropic-workspace-id`, which carries the ID of the workspace that the key resolved to. In Python, sending the Messages API request through `with_raw_response` gives access to the headers:

```python
import anthropic

client = anthropic.Anthropic()

response = client.messages.with_raw_response.create(
    model="claude-opus-5-6",
    max_tokens=1024,
    messages=[{"role": "user", "content": "Hello, Claude"}],
)
workspace_id = response.headers.get("anthropic-workspace-id")
print(f"Workspace ID: {workspace_id}")
```

Before running it, she sets `ANTHROPIC_API_KEY` to a key scoped to a single workspace, not to an Admin API key. The printed line looks like `Workspace ID: wrkspc_01JwQvzr7rXLA5AGx3HKfFUJ`.